**I'm new to this. If I ask Windsor.ai for Paid Media how my ads are doing, which basic numbers will I get back?**

The general reports from this Claude marketplace plugin cover spend, clicks and conversions. You can see them broken down by platform, campaign, ad set and ad. CPA (cost per acquisition) and ROAS (return on ad spend) are included too, with a condition: the plugin's listing offers them only where they are reported. The platforms the plugin works with are Google Ads, Meta Ads, TikTok Ads, LinkedIn Ads, Microsoft Ads and Amazon Ads, and some of them have additional platform-specific reports.